Adopting Linked billing begins with a single registration. The feature, in beta on the Claude API, has each customer of a product pay for the Claude usage in that product through the customer's own Claude organization. To enable it, the developer registers the product as an OAuth app in the Claude Console. This is done once, it must be finished before the first customer links, and whoever does it needs the Admin role in the developer's Claude organization for each step.